Step 9 (Quality Check) closes Task 2 (Financial Modeling) of the initiating-coverage skill, part of the equity-research plugin in Anthropic's GitHub repository anthropics/financial-services. It is a 10-item checklist for verifying the integrity of the Excel model. The first five items tell Claude to test formulas by spot-checking calculations, change an assumption and verify the model updates correctly, test scenario switching, verify the blue/black/green color coding (blue for hardcoded inputs, black for formulas, green for links to other sheets), and check that the balance sheet balances for all years.